**The compiler stage**

The compiler is one of two Claude stages in the content moderation pipeline of the Claude Cookbook guide "Content policy enforcement with Claude". It runs once per policy change and turns each policy clause into rules over the fields of the extraction schema, the developer-written list of typed facts about content. A static validator checks the compiled rules, and the guide compiles with a validator-driven repair loop. The Python notebook brings in the relevant functions like this:

```python
from engine import evaluate, validate_document
from pipeline import compile_policies, compile_single_rule, extract_fields
```